# Counting searches: the `max_uses` parameter

In the Claude Messages API, the web search tool accepts an optional `max_uses` value that bounds how many searches happen in one turn. Every attempt counts, including searches that fail. As a guide to scale, a single-fact question usually needs between one and three searches, while comparative or multientity research can reach ten or more.

What happens at the limit depends on how the search was called. Claude can call the tool directly, or it can call it from code execution through dynamic filtering, a feature of `web_search_20260209` and later in which code filters results before they enter the context window. A direct call beyond the limit produces a `web_search_tool_result` that is an error with the code `max_uses_exceeded`. A call beyond the limit from inside code execution causes that code execution run to end with an error.

A turn is not always one request. A request continues the current turn in two cases: it resumes after a `pause_turn`, or its final message holds nothing but `tool_result` blocks. Searches made in the turn's earlier requests are charged against the same limit. Those that Claude ran from code execution through dynamic filtering are the exception and do not carry forward. For example, with `max_uses` set to 5 and three direct searches made before a `pause_turn`, the resumed request has two left.

Resumable Messages, a beta feature, changes the unit of counting. When a turn is resumed with a resumption token, the limit applies separately to each request, so the total for the turn can exceed `max_uses`.